**`user_profile_not_billable` (Claude API error)**

`user_profile_not_billable` is a Claude API error code that comes with HTTP status 403. It means that the request's user profile cannot be billed. A user profile is the record of an end customer that a platform registers so that a request can name who it is for. The response gives no more specific error code and does not say what the reason is.

```
error_code: "user_profile_not_billable"
details: UserProfileNotBillableErrorDetails
```